**Q: Can someone show me a full Python request where Claude gets a tool but picks for itself whether to use it?**

The Claude Cookbook "Tool choice" notebook (published May 15, 2024) does this with the Anthropic Python SDK and Claude Haiku 5.5. It creates a client and sets `tool_choice` to `auto`, the type that leaves the decision to Claude:

```python
from anthropic import Anthropic

client = Anthropic()

response = client.messages.create(
    system=system_prompt,
    model="claude-haiku-5-5",
    messages=messages,
    max_tokens=2048,
    tool_choice={"type": "auto"},
    tools=[web_search_tool],
)
```

In that call, `system_prompt` is a string of instructions on when to search, `messages` is `[{"role": "user", "content": user_query}]`, and `web_search_tool` is a dictionary with `name`, `description` and `input_schema` for a mock search tool.